**Why can't Claude Code search the web since I signed in through our Claude apps gateway? Is something misconfigured?**

Nothing is broken. Server-side web search is not available through the Claude apps gateway, the self-hosted service your organization runs between Claude Code and its model provider.

The cause is what the client can see. A gateway can route to upstream providers such as Amazon Bedrock, Microsoft Foundry, or the Anthropic API, and the Claude Code CLI can't tell which one is handling its requests. Without knowing the provider, it has no way to verify that web search is supported, so it disables WebSearch on gateway sessions.